The DualEntry plugin for Claude can access and create financial records across a user's ledger, according to its Claude marketplace listing. The listing attaches a condition to this capability: "Access is governed by your existing DualEntry role and permissions." What a user can reach or create through the plugin therefore follows the role and permissions that the user already holds in DualEntry.